# Troubleshooting: a batch request for more than 128,000 output tokens fails

**Symptom.** You submitted a batch to the Message Batches API, which processes Messages requests asynchronously, with `max_tokens` above 128,000, and the long request failed.

**Check the beta header.** Without extended output, a batch request's `max_tokens` is capped at 128,000. Extended output is a beta, and sending the `output-300k-2026-03-24` header raises that cap to 300,000. When searching your code for the setting, look for `maxTokens` in Java and PHP or `MaxTokens` in C# and Go.

**Check the model.** The header is not sufficient alone. The model must have a batches ceiling in the output limits table, as Claude Opus 5.5 does. Claude Opus 5.6 and Claude Sonnet 5.6 fail any request for more than 128,000 output tokens even when the header is present. That error might stay hidden until the batch ends, so a batch that was created without complaint can still contain this mistake.

**Check the API.** Extended output is exclusive to batches. Moving the request to the synchronous Messages API does not give you the 300,000-token cap.

**Read the results.** Every request has a `result` field showing whether it `succeeded`, `errored`, was `canceled` or `expired`, and `errored` entries carry additional error information. Requests are handled independently, so a failed one does not affect the rest of the batch.

**Fix it.** A submitted batch cannot be edited. If you notice the wrong model while the batch is still processing, cancel the batch and submit a new one that uses `claude-opus-5-5` with the header. Cancellation might not take effect right away. To stay on Claude Opus 5.6 or Claude Sonnet 5.6, keep `max_tokens` at or below 128,000.